Because a session in Claude Managed Agents (beta) is a stateful resource, its transcript remains stored after the agent's work is over, and it stays until you delete it. Removing transcripts is therefore a step you take yourself. As for eligibility, Managed Agents does not qualify for ZDR (zero data retention); self-hosted Managed Agents under Legacy ZDR is the sole exception.